`file` blocks hold a skill's files in the Anthropic Terraform provider, and an import can't fill them. When you import a skill and generate its configuration with `terraform plan -generate-config-out=generated.tf`, write those blocks into `generated.tf` yourself. Secrets have the same limit, since they can't be imported either. They belong in write-only arguments, recognizable by names ending in `_wo`, on vault credentials and on a deployment's GitHub repository.